"How our partners are putting Opus to work for cybersecurity" is an article that Anthropic published on May 21, 2026. It follows up on a set of technology and services partners building on Claude Opus, whom Anthropic had first shared when it launched Claude Security in public beta. The article reported that several of those partner offerings were now live and presented early results from companies including Wiz, Palo Alto Networks and Accenture.